**How policy-diff ends its output**

The policy-diff skill, in the regulatory-legal plugin of Anthropic's claude-for-legal repository, compares a changed regulation with a company's policies and reports the gaps. Its instructions tell Claude to close that report with the next-steps decision tree, a set of options for what to do after the diff. The tree is defined in the `## Outputs` section of the plugin's CLAUDE.md configuration file. The skill states the division of labor in one line: "The tree is the output; the lawyer picks."